A backend engineer at a travel startup wants to send a hand-written fix to a client library. A colleague warns him that a program produces most of the library's files, and he worries that his change will vanish the next time that program runs.

The library is the Anthropic SDK for TypeScript (`@anthropic-ai/sdk`), and the colleague is right about its origin: the CONTRIBUTING.md of anthropics/anthropic-sdk-typescript states that "Most of the SDK is generated code." A manual edit isn't lost, though. Modifications to the code are persisted between generations, meaning between runs of the generator. The risk is a different one: the edit may result in merge conflicts between the manual patch and changes coming from the generator. His fix will survive regeneration, but he should expect that it may collide with later generated changes.